A developer builds an archive tool that collects Claude session records for an enterprise customer. Staff there use Claude inside spreadsheets, slide decks, documents and mail on their own machines. The customer accepts only non-beta integrations, so these sessions were left out of the archive.

They can now be included. Since September 24, 2026, the local session endpoints of the Compliance API, which cover sessions on users' machines, are out of beta for Claude for Microsoft 365 sessions in Excel, PowerPoint, Word, and Outlook.

These sessions are identified by `product_surface`: their values begin with `office_agents`. A prefix match is therefore the right test, shown here in Python for a value already read from the API:

```python
is_m365 = product_surface.startswith("office_agents")
```

The September 24 change names only these four Microsoft 365 apps, so the filter keeps the archive to the sessions that it covers.